A two-lawyer team at a growing software company faces a pile of vendor contracts this month and an acquisition next quarter, and wants to know which tools cover each. Claude for Legal splits this work across two plugins.

For the contracts, `commercial-legal` adds playbook-aware review of vendor agreements, NDAs and SaaS subscriptions, along with amendment tracing, a renewal register with cancel-by alerts, escalation routing and stakeholder summaries.

For the deal, `corporate-legal` adds M&A diligence with tabular review and citation-per-cell, plus disclosure schedules, closing checklists, written consents, board minutes, an entity compliance tracker and post-close integration. In Claude Code, after adding the marketplace, they install both:

```bash
/plugin install commercial-legal@claude-for-legal
/plugin install corporate-legal@claude-for-legal
```

Outputs are drafts for attorney review.